`--platform linux/arm64` is the Docker build flag that the archived riv2025-long-horizon-coding-agent-demo always uses for its agent image. Its CLAUDE.md explains that images must be ARM64 because Bedrock AgentCore runs on Graviton. The build command in the project looks like this, with `<ECR_URI>` standing for the registry address that `make show-config` prints:

```bash
docker build --platform linux/arm64 -t <ECR_URI>:latest .
```